Two coworkers at a bakery are splitting the cost of a farewell present for their manager. Jun has picked out several candidates on Gadget Flow and needs something short to paste into a message so that Ana can look at them herself.

The Gadget Flow plugin for Claude includes a skill for that step, called `share-gadgets`. It puts Gadget Flow products, a comparison or a blog guide into a short list with Gadget Flow links, which a person can copy and share with someone else.

The listing in the Claude marketplace says the skill is for use when someone asks to share, send or forward such items. Jun can ask Claude to share his picks, copy the resulting list, and pass it to Ana, who can follow the links to Gadget Flow.